A product manager at an events company has a wish list from clients: party hats on attendees, a sponsor logo in the corner, and translated text over signs held up to the camera. She wonders whether these need three different technologies.

All three appear among the use cases for one class, `VideoProcessor`, in the Zoom Video SDK for Web. That class intercepts and modifies video frames before transmission. The partner-built Zoom plugin's reference lists five uses:

- Face detection: bounding boxes and landmarks.
- AR effects: glasses, hats and masks.
- Beauty filters: skin smoothing and color correction.
- Overlays: text, logos and watermarks.
- Real-time translation: OCR plus a translation overlay.

Her hats fall under AR effects, the logo under overlays, and the signs under real-time translation. A developer builds such processing by extending the class and implementing `processFrame()`.